**Which setting to adjust: reasoning per step or total work?**

Tuning a Claude agent involves two separate questions. If the concern is how thoroughly each individual step gets reasoned through, the control is `effort`. If the concern is the overall amount of work done over the whole agentic loop, the control is `task_budget`, an advisory token allowance in beta on the Messages API that needs a supported model, such as Claude Opus 5.6, and the `task-budgets-2026-03-13` header. One handles depth and the other breadth, so they work together and neither replaces the other.